**Q: Upstream API call fails inside my TypeScript MCP tool. What should the handler do?**

Throw an error with a message that says what failed. In a Model Context Protocol server written with the TypeScript SDK, an error thrown by a tool handler reaches the client as a tool result marked as an error, so the model can see what went wrong. The `get_forecast` tool of the MCP weather example server does this when its request to the weather service returns nothing. Here `makeNWSRequest` is the server's own helper for calling the NWS API:

```typescript
const forecastData = await makeNWSRequest<ForecastResponse>(forecastUrl);
if (!forecastData) {
  throw new Error("Unable to fetch detailed forecast.");
}
```